**Migration guide: moving Claude Managed Agents definitions out of Python and into `ant apply`**

A prototype on Claude Managed Agents often builds its environment, agent and session in one Python function. These steps reshape it for production.

**1. Sort the calls into two planes.** Creating or updating an agent or environment is control-plane work. Running a session against an agent ID that was saved earlier is data-plane work. In the recommended arrangement the `ant` CLI handles the first kind and the application handles the second.

**2. Put the definitions under version control.** Describe agents and environments as files in the repository and sync them with `ant apply`. This is preferred to creating them from code. Keep `client.beta.agents.create` and `client.beta.environments.create` only where provisioning must happen programmatically, and even then run them during setup.

**3. Take `agents.create` out of the request path.** An agent persists once created, so it is made one time and referenced by ID afterwards. The handler shrinks to a session call:

```python
import anthropic

client = anthropic.Anthropic()

def start_run(agent_id, environment_id):
    return client.beta.sessions.create(
        agent=agent_id,
        environment_id=environment_id,
        async_tools={"type": "enabled"},
    )
```

Here `agent_id` and `environment_id` are values that the application stored after setup.

**4. Remove the hardcoded key.** The package installed by `pip install anthropic` resolves credentials itself when `anthropic.Anthropic()` receives no arguments. It uses `ANTHROPIC_API_KEY`, `ANTHROPIC_AUTH_TOKEN` or a profile from `ant auth login`, and this is the preferred form for local development. Write `anthropic.Anthropic(api_key="your-api-key")` only when one particular key has to be injected.